**Q: I heard Anthropic maintains an official base image for running Claude Code in dev containers. Should our team build on top of it?**

What Anthropic provides is a reference dev container, and it is a working example rather than a maintained base image. You'll find it in the `.devcontainer` directory of the `anthropics/claude-code` repository on GitHub.

The example brings together four things: the Claude Code CLI, an egress firewall that limits outbound network traffic, persistent volumes, and a Zsh-based shell. Its purpose is to show how those pieces fit together before you apply them to your own configuration. If your team already has a dev container, you can add Claude Code to it through the Claude Code Dev Container Feature.